**Troubleshooting: looking for the safety evaluations of Claude Mythos 5.1**

*Symptom.* Your team is reading up on Claude Mythos 5.1 (Claude API model ID `claude-mythos-5-1`) before adopting it. You search for a system card devoted to that model alone, and what turns up has Claude Fable 5.1 in its name too.

*Cause.* You have found the right document. Anthropic reports the safety evaluations and deployment decisions for these two models together, in a single system card shared by Claude Mythos 5.1 and Claude Fable 5.1. Underneath, they are the same model. Claude Mythos 5.1 is the version restricted to organizations that Anthropic has verified.

*Resolution.* Read the shared card at https://www.anthropic.com/claude-fable-5-1-mythos-5-1-system-card.

*Related questions that come up in the same review.*

- **Can we call the model yet?** The status of Claude Mythos 5.1 is active with verification required. To request access, apply to the Anthropic verification program that matches your use case, for example the Cyber Verification Program.
- **How long will it be around?** Retirement will come no sooner than September 1, 2027. The model deprecations page, https://platform.claude.com/docs/en/about-claude/model-deprecations, tracks lifecycle status and retirement commitments for every Claude model.
- **Is there a newer version?** Yes. Claude Mythos 5.2 is the current Mythos model, and a migration guide describes what changes when moving from Claude Mythos 5.1. The shared card above names the two 5.1 models, so confirm which version you plan to run before citing it.